The head of IT security at a retailer has been told that software will soon act across the company's systems without a person approving each step, and he needs to decide what to ask before it goes live. The Anthropic and Google Cloud webinar "Claude on Google Cloud: Monitoring and Securing Agents at Scale" names two questions for security and IT teams like his. One concerns control: how to enforce what an agent is allowed to do. The other concerns the record: how to trace and audit what the agent actually did. According to the webinar's description, these questions arise because autonomous agents can now take actions across systems, make decisions without manual human review, and operate at scale. The technical session, a rebroadcast of a June 24 event, sets out to answer both in production.